**Is a workspace ID mandatory for a federated admin workload?**

*I always set `ANTHROPIC_WORKSPACE_ID` out of habit and figured it limits what the job can touch.*

It's required only when the Workload Identity Federation rule is enabled for all workspaces or for more than one. It limits nothing on the Claude Admin API's `org:admin` endpoints, which ignore the binding.

When the rule does need it, the client matters. Unlike the Anthropic SDK, the `ant` CLI passes the workspace into the token exchange only through a federation profile. Create a profile that sets `workspace_id`, and set `ANTHROPIC_PROFILE` to that profile's name. The `--workspace-id` flag is no substitute, because it never reaches the exchange.